The Claude Tag API can manage two parts of a Claude Tag Bundle as of December 22, 2026: its service credentials, and its allowed or blocked domains. The endpoints are in beta for Claude Enterprise organizations, and requests must carry the beta header `experimental-claude-tag-2026-10-21`. Existing Enterprise Admin API keys are able to make these changes if they have the `write:claude_tag` scope.